Gareth maintains a nightly shell script that calls Claude Code to summarize test failures. He wants the script to stop early with a clear message whenever the machine is not signed in.

The command `claude auth status` gives him a clean check. It shows Claude Code's authentication status as JSON, and it exits with code 0 if logged in and code 1 if not. The script can branch on that exit code alone:

```bash
if ! claude auth status > /dev/null; then
  echo "Claude Code is not logged in"
  exit 1
fi
```

When Gareth checks by hand and would rather not read JSON, he adds `--text` for human-readable output:

```bash
claude auth status --text
```